**How Claude plans pay for Fable models**

Claude Fable 5.2, Claude Fable 5.1, and Claude Fable 5 are offered on every paid Claude plan: Pro, Max, Ultra, Team, and Enterprise. The Free plan doesn't offer them. Within one plan, the three models are treated alike, so the plan and seat type decide how Fable usage is paid for. There are three arrangements.

**Included in the plan.** Max plans, Ultra plans, premium seats on Team plans, and premium seats on legacy seat-based Enterprise plans have Fable models as a standard part of the plan. Up to 50% of the weekly usage limits can go to Fable models at no extra cost. That usage comes out of the plan's regular weekly limits, and Fable models consume those limits faster than other Claude models do.

**Paid with usage credits.** Usage credits are pay-as-you-go payments for usage beyond what a plan includes. On Pro plans and standard seats on Team plans, Fable models fall outside the plan's usage limits, apart from the limited-time Fable 5.2 launch offers, so they run on usage credits from the start. Standard seats on seat-based Enterprise plans are also outside the included group, with one more condition: the member can use Fable models only if the organization has enabled usage credits.

**Billed at API rates.** Usage-based Enterprise plans pay standard API rates for Fable models, and so does the Claude API. Current per-model prices are on the API pricing page.

A single Team organization can therefore contain two arrangements at once. A colleague on a premium seat uses Fable 5.1 out of the weekly limits, while a colleague on a standard seat pays for the same model with usage credits.